**Between hitting pause and seeing `paused`, can anything new still execute in the sandbox? Asking about self-hosted Claude Managed Agents.**

Yes. For as long as the agent is `pausing`, any worker can start a queued command or file write, including one that the session history already shows as interrupted.

Commands that were already running depend on what runs them. The sandbox images that ship with the release usually end them at once, or within about 30 seconds if the worker still responds. Other workers can let those commands run to completion.

In both cases, stop the sandbox yourself, then check whether the last tool calls took effect. The history alone won't settle that question.